**`--use-anthropic-gh false` on Claude Code self-hosted runners**

`--use-anthropic-gh false` turns off the built-in `gh api` that Claude Code's self-hosted runner supplies by default since version 2.1.326. The built-in command is given to Linux and macOS sessions that have no `gh`. It works via Anthropic, which adds the session's GitHub sign-in if there is one.

```bash
--use-anthropic-gh false
```